**Before my automation changes anything, I'd like it to print which Claude organization it's connected to. How would that look in Python, and where does the credential go?**

Call the Admin API's organization info endpoint with `client.organization.retrieve()`. The returned object carries the organization's `id` and `name`:

```python
client = anthropic.Anthropic()

organization = client.organization.retrieve()

print(f"id: {organization.id}")
print(f"name: {organization.name}")
```

No credential appears in the code because the default client of the Python SDK takes it from the environment. Put an Admin API key in `ANTHROPIC_API_KEY`, or an access token in `ANTHROPIC_AUTH_TOKEN`. If you mean to use the token, unset `ANTHROPIC_API_KEY` first: while that variable is set, the SDK sends the key and not the token.